**Add RBAC Group Member (Claude API)**

Add RBAC Group Member is the Claude API organization endpoint that adds a User to an RBAC Group. It is called with the HTTP POST method, and the `rbac_group_id` path parameter identifies the group that the User joins:

```
POST /v1/organizations/rbac_groups/{rbac_group_id}/members
```

One restriction applies. When a group was provisioned by an identity provider, which is shown by the source type `"scim"`, its membership cannot be modified via the API.